Access Transparency is the Anthropic feature that records when Anthropic personnel access a customer's data. It does so for everything that falls within the feature's coverage. One limit matters to organizations using Enterprise Frontier Safeguards (EFS, in beta): on Claude Platform, meaning the Claude API set up in the Claude Console, Access Transparency has no record for data held in customer-owned storage, such as the bucket that EFS requires.